**Claude Opus 5: which effort levels accept disabled thinking**

Claude Opus 5 has thinking on by default in the Claude API, yet it allows thinking to be switched off with `thinking: { type: "disabled" }`. The setting is accepted only when `output_config.effort` is `high` or lower, which covers `low`, `medium` and `high`. At `xhigh` or `max`, the combination returns a 400. These two fields of a TypeScript `client.messages.create` request form a valid pair on Claude Opus 5:

```typescript
thinking: { type: "disabled" },
output_config: { effort: "medium" },
```